An engineering manager is deciding whether to connect his team's chat to their coding assistant. He first wants a list of what the assistant could do there.

The Slack plugin for Cursor IDE and Claude Code connects to the Slack MCP server, Slack's hosted server that supplies the agent's Slack capabilities. Those capabilities fall into four groups:

- **Search** finds messages, files, users and channels, both public and private.
- **Messaging** sends messages, retrieves channel histories and accesses threaded conversations.
- **Canvas** creates and shares formatted documents and exports content as markdown.
- **User Management** retrieves user profiles, including custom fields and status information.

The list shows him that the access covers writing as well as reading, since the server can send messages and create documents in the workspace.